**Is business-pulse QuickBooks-only? We keep our books in Xero, and a subsidiary is on NetSuite.**

No. In Anthropic's small-business plugin, the business-pulse skill accepts any of five ledgers, meaning accounting systems, for its Cash & Finance section: MYOB, NetSuite, QuickBooks, Xero or Zoho Books. The skill treats them as peers, following the plugin's shared rule in `../../shared/connector-neutrality.md`, so none of them is the preferred one.

Your setup does trigger one extra step. When two ledgers are connected, the owner names one of them as the source of record for totals. With Xero and NetSuite both connected, you would choose which of the two supplies the totals in the pulse.